**Claude keeps going back to my Agent Skill's reference file. That means it's a good file, yes?**

Possibly, but treat it as a placement signal. An Agent Skill has a main `SKILL.md` and optional bundled files that Claude reads only as needed. When Claude repeatedly reads the same bundled file, the pattern is called overreliance, and it is a reason to consider moving that content into the main `SKILL.md`.

Check the opposite extreme as well. Ignored content is a bundled file that Claude never accesses, and it has two possible explanations: the file might be unnecessary, or the main instructions might signal it poorly. How often Claude opens each file is worth noting on every iteration of the Skill.